The lead-response workflow in Claude for small business, headed "Never lose a lead" by Anthropic, can work at all hours. In Anthropic's example, an inquiry that comes in at 9pm gets a reply offering two real meeting times, and those land in the owner's CRM before the owner wakes up. How often Claude asks for approval is the owner's choice.